Structured outputs is Anthropic's answer to a problem in production applications and agents: a single error in data formatting can cause cascading failures. Anthropic says the Claude Developer Platform feature guarantees that the response matches the exact structure the developer defines, without any impact on model performance. It made this claim in the November 14, 2025 launch for Claude Sonnet 4.5 and Claude Opus 4.1.